**Q: Why does `output_format=Invoice` still work on an SDK helper in `anthropic` 1.x while the dict version next to it has to go? Both look like the same parameter.**

The value decides the outcome. In version 1.x of the `anthropic` Python SDK, a helper method that receives a model class as `output_format=Model` needs no edit. A raw dict is the breaking case: it moves under the `"format"` key of `output_config`, and that applies on helpers and non-helpers alike.

```python
# Model class on a helper: unchanged
output_format=Invoice

# Raw dict on any call, before the upgrade
output_format={...}

# The same dict on 1.x
output_config={"format": {...}}
```

Check each occurrence by what it passes. Your `Invoice` line stays, and the dict gets rewritten.